Three performance strategies extend a Claude ticket router beyond standard prompt engineering techniques and guardrail strategies in complex scenarios. A taxonomic hierarchy of classifiers arranges intents in a tree and suits cases with 20 or more intent categories. Vector database similarity search retrieves the most relevant examples when tickets are highly variable. Explicit edge case handling adds instructions or examples to the prompt for tickets that Claude might otherwise misclassify.